Listing files or fetching batch results may keep working in a Claude Platform on AWS workspace where uploads and batch submission are already blocked. That is expected when the IAM Deny names only the creation actions and an attached Allow policy grants the reads. Actions that get, list or delete files, and those that get, list, cancel or delete batches, are separate and must each be denied explicitly. A creation-only Deny covers exactly two actions, `CreateBatchInference` and `CreateFile`.